**We host a bootstrap endpoint for the Claude for Office add-in. To give one analyst an extra model, I only need to send that one new model, right?**

No. In the bootstrap response (the per-user JSON your endpoint returns to the add-in at startup), `available_models` is an override of the model picker for that user, so the array has to name every model the user should keep, and the new one alone is not enough. It has the same semantics and entry forms as the `available_models` manifest key: a JSON array of model ids, `{id, label}` objects, or a mix of both.

```json
"available_models": [{ "id": "claude-opus-4-8", "label": "Opus 4.8" }, "claude-sonnet-5"]
```

Here the first entry is an object with a label and the second is a bare id.